Marisol runs a neighborhood bakery and wants a ring-shaped chart on her sales page showing how orders split between bread, pastry and coffee, with the key beside the ring.

The build-dashboard skill, part of the data plugin in Anthropic's GitHub repository anthropics/knowledge-work-plugins, supplies a Chart.js helper for this: `createDoughnutChart(canvasId, labels, data)`. It takes the id of a canvas element, the segment names and their values, and creates a chart with `type: 'doughnut'`. The options include `cutout: '60%'`, `responsive: true` and `maintainAspectRatio: false`. Each segment is filled from the dashboard's `COLORS` array with `'CC'` appended and gets a white two-pixel border. The legend goes on the right.

```javascript
datasets: [{
    data: data,
    backgroundColor: COLORS.map(c => c + 'CC'),
    borderColor: '#ffffff',
    borderWidth: 2,
}]
```

```javascript
legend: {
    position: 'right',
    labels: { usePointStyle: true, padding: 15 }
},
```